Analyzing support data, building a profile of a customer and adding the Intercom chat widget to an app are three separate jobs, and each has its own skill in Claude Code's Intercom integration. The first job belongs to Intercom Analysis, the second to Customer 360 and the third to Install Messenger. Together these make up the three core skills of the Intercom plugin in the Claude marketplace.